**Is there a machine-readable flag for programmatic tool calling support, or do I have to try a request and see?**

There is a flag, so trial and error isn't needed. The Models API reports a `capabilities.code_execution.supported` value for a model, and that value tells you whether the model supports programmatic tool calling, the Claude API feature where Claude's code calls your tools inside a code execution container. You can read it before sending any request that depends on the feature. The lookup is more dependable than watching whether a tool version is accepted: Claude Haiku 4.5 accepts `code_execution_20260120`, the minimum version the feature requires, along with later versions, but lacks programmatic tool calling.